**Does the EFS customer bucket accept non-TLS requests?**

No. In the CloudFormation template for a customer-held Amazon S3 bucket with Enterprise Frontier Safeguards (EFS), a bucket policy statement named `RequireTls` refuses them:

```yaml
- Sid: RequireTls
  Effect: Deny
  Principal: "*"
  Action: "s3:*"
  Resource:
    - Fn::Sub: "${RetentionBucket.Arn}"
    - Fn::Sub: "${RetentionBucket.Arn}/*"
  Condition:
    Bool:
      aws:SecureTransport: "false"
```

Here `RetentionBucket` is the bucket created by the stack. The two resources cover the bucket itself and every object in it, `s3:*` covers every S3 action, and the wildcard principal covers every caller. Whenever `aws:SecureTransport` is `"false"`, the request is denied, which means Anthropic's roles and your own users alike must connect over TLS.